Request bodies of up to 64 MiB are what your AI security server should accept before it receives entire files through the beta file checks of Claude Enterprise's Inference hooks. A server with a lower ceiling needs **Largest file size (MB)** lowered so the file frames fit. Whole files, including portions the app never shows, are added where the upload route can send them once **Send file content** is on. Leave it at its default of off unless the server needs the file's bytes; it's available only with **Check files** on.